**What if a meeting attendee isn't in Salesforce?**

*I take lots of discovery calls with brand-new prospects. When Claude in Chrome logs my calls and can't find someone in the CRM, what happens?*

Claude Academy's call-logging example shows this case. A 4:00 PM discovery call with NewCo has an attendee, alex@newco.io, whose email matches no Salesforce contact. Claude in Chrome marks that meeting "Needs input" while the four matched calls are "Ready to log", and it offers three choices:

- create a new contact record
- log the activity against the Account only
- skip the call

In that example, Claude waits for the user's choice and the remaining call summaries, then shows the complete batch for final review.